# How far does one approval reach?

Clicking "yes" on a browser action grants something, and its scope is worth knowing. In the beta browser toolset of Claude's Python and TypeScript SDKs, the `confirm` callable decides whether a call runs. Anthropic's Python example remembers answers this way, where `name` is the member (the browser action), `page` the tab's URL, `detail` the escaped input, `question` the prompt, and `ask_user()` your own function:

```python
def make_confirm():
    granted: set[tuple[str, str, str]] = set()

    def confirm(context):
        ...  # name, page, detail and question are built here
        if page is None or urlsplit(page).scheme not in ("http", "https"):
            return ask_user(question)
        key = (name, page, detail)
        if key not in granted and ask_user(question):
            granted.add(key)
        return key in granted

    return confirm
```

**Across repeats.** An identical input to the same member on the same page passes silently the second time. Changing the input or the page produces a new key and a fresh question.

**Across origins.** Nothing is remembered for a tab lacking a URL or using a scheme other than `http` or `https`. Every gated call there prompts. TypeScript tests this with `URL.parse(page)?.protocol`.

**Across toolsets and people.** The set belongs to one call of `make_confirm()` (`makeConfirm()` in TypeScript), and the next call begins empty. One factory call per toolset, and one toolset per user, keeps approvals separate.

**Across time.** The person approves the page described by the latest state report. The page can change between that report and the moment the call runs.

**Across members.** Gating `javascript_exec` and `file_upload` says nothing about a purchase, a sent message or accepted terms. Those happen through `left_click`, `type` and similar members, which must also be asked about if a person is to approve them.